**Q: Can I get the user profile list back alphabetically in the Java SDK? Also, when did the external user fields show up?**

Yes. Anthropic Java SDK 2.60.0 (2026-09-01) added sorting of the user profile list by name with `order_by=name`.

The two external user fields came in separate releases. Version 2.60.0 added `external_user_onboarded_at` to user profiles. Version 2.62.0 (2026-09-10) added `external_user_details`, along with the beta value `user-profiles-2026-09-04`. A project that needs name sorting and both fields needs 2.62.0 or later, while 2.60.0 is enough for sorting and `external_user_onboarded_at`. User Profiles was later made generally available in version 2.74.0 (2026-10-20).